The Intuit QuickBooks plugin for Claude is available in the US, according to the Claude changelog entry that announced it on December 7, 2026. It is offered on every Claude plan, and the entry lists web and desktop as the places where it works. Users add it from Plugins and connect an Intuit account.